Work that forms a single chain of dependent steps, or that fits within one context, is best given to one Claude model. Splitting it adds three expenses that a lone model never incurs: planning, handing off and merging results. Anthropic's measurements agreed across all cases of this kind, with the win going to the coordinating model run solo at reduced effort. The design that lost was the orchestrator pattern, where a frontier model coordinates cheaper worker models.